Suppose a coding agent in Claude Managed Agents needs package managers and MCP servers, but its cloud environment should otherwise have limited networking. In the Anthropic Go SDK, both allowances are boolean fields set to `anthropic.Bool(true)`: `AllowPackageManagers` and `AllowMCPServers`. They belong to `anthropic.BetaLimitedNetworkParams`, which reaches the cloud configuration's `Networking` field through the union variant `OfLimited`.

```go
limited := &anthropic.BetaLimitedNetworkParams{
    AllowPackageManagers: anthropic.Bool(true),
    AllowMCPServers:      anthropic.Bool(true),
}

cloud := &anthropic.BetaCloudConfigParams{
    Networking: anthropic.BetaCloudConfigParamsNetworkingUnion{OfLimited: limited},
}
```